**I get that zooms are discouraged in Seedance prompts, but telling it to keep the camera static is fine, right?**

Not in the QuickDesign skill's view. Its first-frame reference, in anthropics/claude-plugins-community, puts "Static camera holding the position steady" on the list of phrasings to avoid in Seedance R2V (reference-to-video) segment prompts, because a static hold still counts as camera-motion direction. The same list has "The camera slowly zooms in toward her face throughout the shot", "Slow push-in motion" and "The camera pulls back gradually". QuickDesign wants each of these replaced by a description of the segment's starting framing, for example "Medium shot framing chest-up".